Some problems affect a whole organization on the Claude API, such as a customer-managed encryption key that your key management service keeps refusing. You can have Anthropic report them by sending events to a URL that you choose. Registering that URL creates what Claude Platform calls an organization webhook endpoint. Plan around its release stage: on the Claude API it is a beta feature, identified by the beta header `webhooks-2026-10-07`.